At quarter's end, a bookkeeper named Gideon corrects the billing information on his marketing agency's Claude Team plan. He then opens last month's invoice and finds the old information still on it. He assumes that the save failed and is about to enter everything again.

An unchanged old invoice is the expected result. Updates to a Claude Team plan's billing details apply only to future billing cycles, and previously completed invoices cannot be updated retroactively. That covers changes such as adding or modifying a Tax or VAT ID through the "Update" button next to the payment method in Billing Settings. Last month's invoice therefore says nothing about whether Gideon's edit was saved, and re-entering the details will not alter it. The place to look for the corrected details is the invoice for a future billing cycle.